`classify-{i}` names each request in Anthropic's end-to-end Python example for the Claude Message Batches API. That example labels texts in bulk with Claude Haiku 5.5 and sends one request per text. The user message comes from the template `f"Classify as positive/negative/neutral (one word): {text}"`, filled with a different text each time.

```python
requests = [
    Request(
        custom_id=f"classify-{i}",
        params=MessageCreateParamsNonStreaming(
            model="claude-haiku-5-5",
            max_tokens=1024,
            output_config={"effort": "low"},
            messages=[{
                "role": "user",
                "content": f"Classify as positive/negative/neutral (one word): {text}"
            }]
        )
    )
    for i, text in enumerate(items_to_classify)
]
```